**Worked example: a monthly budget spreadsheet with the `xlsx` skill (Python SDK, beta)**

This example follows the Claude Cookbook tutorial "Introduction to Claude Skills" (October 14, 2025). A skill packages instructions and helper scripts for a task, and the Anthropic-managed `xlsx` skill covers Excel. Because it handles the Excel-specific formatting and formulas itself, the prompt describes the spreadsheet in everyday language.

```python
import os
from anthropic import Anthropic

client = Anthropic(api_key=os.getenv("ANTHROPIC_API_KEY"))
MODEL = os.getenv("ANTHROPIC_MODEL", "claude-sonnet-4-6")

budget_prompt = """Create a monthly budget Excel spreadsheet.
Income: Salary $5,000, Freelance $1,200, Investments $300
Expenses: Rent $1,500, Utilities $200, Groceries $600,
Transportation $300, Entertainment $400, Savings $1,000
Include:
1. Formulas to calculate total income and total expenses
2. A formula for net savings (income - expenses)
3. Format currency values properly
4. Add a simple column chart showing income vs expenses
5. Use professional formatting with headers
"""

excel_response = client.beta.messages.create(
    model=MODEL,
    max_tokens=4096,
    container={"skills": [{"type": "anthropic", "skill_id": "xlsx", "version": "latest"}]},
    tools=[{"type": "code_execution_20250825", "name": "code_execution"}],
    messages=[{"role": "user", "content": budget_prompt}],
    betas=["code-execution-2025-08-25", "files-api-2025-04-14", "skills-2025-10-02"],
)

for content in excel_response.content:
    if content.type == "text":
        print(content.text)
    elif content.type == "tool_use":
        print(f"Tool: {content.name}")
        if hasattr(content, "input"):
            print(f"Input preview: {str(content.input)[:200]}...")

print(excel_response.usage.input_tokens, excel_response.usage.output_tokens)
```

The request uses `client.beta.messages.create`, not `client.messages.create`, since Skills support needs the beta Messages API. `container` loads the skill, `tools` supplies the code execution tool that Skills require, and `betas` turns on code execution, the Files API and Skills.

Expect a wait. A workbook with charts and formatting typically takes 1-2 minutes, and a Jupyter cell displays `[*]` throughout. Leave the cell running until it completes.

Once the call returns, the loop walks through `excel_response.content`. Blocks of type `"text"` print what Claude wrote, while `"tool_use"` blocks print the tool's name and the first 200 characters of its input. The final line reports token consumption from `usage.input_tokens` and `usage.output_tokens`.